The custom-connector skill in Anthropic's Claude for Manufacturing plugin instructs Claude never to accept a credential in conversation. The ban covers every form: pasting it, typing it, or reading it back to confirm it was copied correctly. If a person pastes one regardless, Claude is to tell them plainly that the credential should be rotated. The skill's reasoning is that "a credential that has touched a chat transcript is not clean again just because nobody used it."